# Troubleshooting: a remote MCP server misbehaves in an interactive Claude Code session

These entries apply to interactive sessions, where the `/mcp` panel lists each MCP (Model Context Protocol) server and its state.

**Symptom: a server that was working now shows as pending.**
The remote server dropped mid-session and Claude Code is reconnecting. It makes up to five attempts first. If all five fail, the server is marked as failed, or as needing authentication when it has to be authorized again. A failed server can be reconnected from `/mcp`.

**Symptom: the failed server shows `retrying`.**
Waiting is a valid response, because Claude Code can continue its retries for up to about a day. To end them, disable the server for the project from `/mcp`.

**Symptom: the server added a tool, but Claude Code still has the old list.**
A server signals changes to its tools, prompts, or resources with a `list_changed` notification. Two causes can leave the list stale:

1. The refresh request failed. Claude Code then keeps what it had previously discovered and replaces it only when a later refresh succeeds.
2. The notification stream is closed. For a server on protocol revision 2026-07-28, the v2 client runtime receives these notifications over a stream that Claude Code keeps open and reopens when it closes. If the stream closes again and again, the next try can be about six hours away, or Claude Code can stop trying for that connection. The last fetched tools, prompts, and resources remain available until the stream is back.

For the second cause, reconnecting the server from `/mcp` brings in its changes without the wait.